Shipping an Apple-platform app that calls Claude with neither an embedded API key nor a proxy is possible in the beta Claude for Foundation Models Swift package. The device instead holds a short-lived access token from Anthropic that charges usage to the developer's workspace. To earn it, every installed copy shows through Apple's App Attest service that it is an authentic, untampered build of the registered app. The mode is selected with `.appAttest(clientID:)`:

```swift
ClaudeLanguageModel(name: .sonnet5, auth: .appAttest(clientID: "clid_..."))
```